**Outcomes in Claude Managed Agents**

Outcomes is a feature of Claude Managed Agents, whose outcome events are part of the Managed Agents beta. It adds a second agent to a session, and that agent has one job: checking the work. You supply a rubric, a written statement of what "done" looks like and how to verify it. The platform then provisions the checking agent, called the grader, in its own context window, separate from the writer agent that produces the deliverable.